The QuickDesign CLI (`@quickdesign/cli`) offers two commands for checking live facts about Sora 2 Image-to-Video, whose slug is `sora2-i2v`:

```bash
quickdesign cost sora2-i2v -d 8
quickdesign video models | jq '.data[] | select(.slug=="sora2-i2v")'
```

The first reports what an 8-second clip costs. The second filters the video model list with `jq` down to the Sora 2 registry entry, which is where the QuickDesign skill says to look for the model's aspect ratios and resolutions.